Sensitive or regulated content calls for one step beyond ordinary slide work: following the data handling policies of the user's own organization. Those policies are what a person should go by when a presentation involves such material and Claude is helping with it. The guidance applies to people using Claude for PowerPoint, the add-in through which Claude generates, formats and reviews decks.